Writing a Falcon Fusion workflow, getting it deployed and running it are the jobs served by a set of Claude skills that discover actions live, author YAML checked against a schema, import and release the workflow, and monitor its execution. The same skills work with Falcon Next-Gen SIEM lookup files. They ship as the CrowdStrike Falcon Fusion plugin, whose page in the Claude marketplace is claude.com/marketplace/plugins/crowdstrike-falcon-fusion.